**Growing or shrinking the tool list mid-conversation**

A harness that inserts a new plain tool on a later turn, or deletes one it no longer needs, invalidates all the thinking that Claude Fable 5.1 produced up to that point. The remaining tools can be word-for-word the same and the earlier blocks still fail. Under preserved thinking, the Claude API's prefix check compares the tools along with the rest of the content ahead of each replayed thinking block. An addition and a removal are both reported as `tool_set_changed`.